**`PermissionRequest` hooks and the agent hook type**

`PermissionRequest` hooks in Claude Code are hooks that can allow or deny a permission request. Version 2.1.280, dated September 22, 2026, changed which hook types run there: an agent-type hook no longer does. The reason given was that the answer from an agent-type hook could never allow or deny the request. In place of running such a hook, the release made Claude Code show an error that points to command hooks or http hooks.